Claude for PowerPoint is an add-in, generally available on Pro, Max, Team, and Enterprise plans, that can revise a deck as well as create one. It makes pinpoint edits to specific slides, and doing so does not require regenerating the entire deck. It can also iterate on feedback while preserving formatting and template compliance, meaning that revised slides continue to follow the deck's template.